A film-production company rebuilds its crews for every shoot, and a small admin tool creates Claude access groups, adds people, and removes them at wrap. Following an upgrade to API version `2026-10-21`, its confirmation messages read "removed from group undefined."

The tool is reading RBAC (role-based access control) fields that the Admin API no longer returns under their old names. Three reads need updating:

| Object | Old | New | Responses |
| --- | --- | --- | --- |
| Group member | `group_id` | `rbac_group_id` | list, add, and removing a member |
| Group | `roles` | `role_ids` | create, list, retrieve, update |
| Role | `name` | `display_name` | list, retrieve |

The broken message comes from the first row: the response to removing a member now identifies the group in `rbac_group_id`. The other two would surface wherever the tool shows a group's roles or a role's label.